**Someone else already has your bucket name**

Terraform creates nothing when a different AWS account owns the Amazon S3 bucket name that you entered for Enterprise Frontier Safeguards (EFS, beta), and a second apply won't get further. The way forward is in the Claude Console: remove the storage destination, connect a fresh one under a different bucket name, and use the commands that its dialog supplies. A CloudFormation deploy that hits a taken name needs the same replacement, with one extra cleanup, which is deleting the failed stack.